Color codes like `E67E22` and `D35400` in the Pitch Agent's slide XML examples are stand-ins, and anyone reusing a pattern is told to swap in the template's own brand colors. That note applies to the examples in a document whose contents run from table implementation, arrow shapes and text boxes through shapes with fill, image insertion and connector lines to unit conversions. The document is the PowerPoint XML Reference of the pitch-deck skill in the GitHub repository anthropics/financial-services.